The swap to real for an outbox mock is planned for v1 in Anthropic's launch-your-agent Claude Code skill. The outbox mock has a Claude Managed Agents agent write its would-be connector calls to JSON files. To replace it, the skill says to add the MCP server to `mcp_servers`, add a vault credential and an `always_ask` gate, and remove the outbox instruction. The payloads that the agent already produces map 1:1 onto the real tool's arguments.